# Decision Guide: With or Without a Template Path for the `3-statement-model` Command

This guide covers one command in the financial-analysis vertical plugin of Claude for Financial Services, Anthropic's `financial-services` repository on GitHub. The command is defined in `commands/3-statement-model.md` inside that plugin.

**Does the command fit the job?**
It fits when you want a 3-statement financial model populated. For this command, that term means a model made up of a Balance Sheet, an Income Statement and a Cash Flow Statement. Its own description is "Fill out a 3-statement financial model template", and its first instruction to Claude is to load the `3-statement-model` skill and populate the model.

**Do you have the path to your template file?**
The command takes a path as its argument, and its argument hint is "[path to template file]". Its instructions cover both cases.

| Your situation | What the command tells Claude to do |
|---|---|
| You provide a file path | Use that file as the template |
| You provide no path | Ask you for your model template |

Either route works from a template that comes from you. Passing the path supplies it at the start, and leaving the path out means the instruction is to request it.

**What should happen to the populated model?**
According to the repository's README, its agents draft analyst work product, models included, for review by a qualified professional, and every output is staged for human sign-off. The README also places responsibility on you for verifying outputs and for compliance with the laws and regulations that apply to your firm.